Step 3 (Build the lesson) of Anthropic's `k12-lesson-plan-creation` skill hands the construction of the lesson to the subject reference file, the per-subject instruction file such as `references/science.md` or `references/ela.md`. Claude is told to follow that file's build section, which covers curriculum branching, grade-band structure, section structure and non-negotiables. While doing so it must respect the skill's copyright guardrail, which means never reproducing curriculum student-facing text verbatim.